Before registering an unpublished photo series, a photographer wants to know what will happen to her files. She does not want a stamp across the images or any change to the originals.

spArxx.io, a blockchain timestamping connector listed in the Claude marketplace, says none of that occurs. According to spArxx.io, the file is "never uploaded, watermarked, or altered." The company calls its process zero-knowledge by design: only the file's cryptographic fingerprint ever reaches spArxx.io, and the contents of the files remain private to their owner.

On spArxx.io's account, then, the photographer's images stay as she made them. The fingerprint goes to the service, and what comes back is a timestamp, which spArxx.io describes as an independently verifiable record of having registered the work first.